Every tool in a meeting notes assistant confirms its work by repeating the input, as in "Saved: ...". The developer discovers that an address Claude wrote into a note was later fetched, although no participant had shared it.

The web fetch tool on the Claude API refuses URLs found only in Claude's own output. By default, however, results of client-side tools (those the application runs) are an allowed source, even when they echo text Claude produced. The same happens with code that prints a URL, a command that prints its input, or an error message that quotes it.

Since none of these tools supplies links worth opening, all client-side results can be excluded:

```json
{
  "type": "web_fetch_20260318",
  "name": "web_fetch",
  "url_sources": {
    "client_tool_results": { "type": "none" }
  }
}
```

Echoed addresses now return `url_not_in_prior_context`, while user messages and search or fetch results still count. `url_sources` also works with `web_fetch_20250910`, `web_fetch_20260209` and `web_fetch_20260309`.